**Reading a child organization's Plugin shares with one key**

*Our company has a parent organization with several linked ones. Can a single key list shares for a Plugin that lives in one of the children?*

Yes, if it is a `read:org_audit` or `read:compliance_org_data` key created for all of the parent's linked organizations (the latter scope works only while the Compliance API is enabled). On `GET /v1/organizations/plugins/{plugin_id}/shares` in the Claude Plugins API, set the `organization_id` query parameter to the child's UUID or its `org_`-prefixed ID. The call then reads that child instead of the organization the key was created in.

A value in neither format returns 400. An organization that isn't a child of the key's parent returns 404, as does one where the Plugins API, which is Claude Enterprise only, is not available.